On an idle device, a Claude Desktop window left in front can delay an update that has already downloaded, and with no limit configured the delay continues until the update force-installs. Administrators of third-party (3P) deployments gained a way to cap that delay in hours with v18.57950.1 (2026-12-08). A notification appears one minute ahead of the restart. The key that holds the number of hours is `autoUpdaterIdleRestartHours`.